**Which Claude Code tool starts subagents**

Starting a subagent, an assistant that handles delegated work in a separate context window, is the job of Claude Code's Agent tool. Its earlier name was `Task`. A settings file or agent definition that contains `Task(...)` was written with that earlier name, and Claude Code still accepts it in both places. For lookups in the Claude Code docs, search for "Agent tool".